`RemoteCommand` and forwarding are the two areas where a Claude Desktop SSH session, which runs Claude Code on a remote machine, behaves differently from `ssh` in a terminal. Desktop skips `RemoteCommand` from your SSH config, which matters if you rely on it to get into a container. It also turns off three kinds of forwarding on its connection to the remote machine: agent forwarding, port forwarding, and X11 forwarding.